**Keyboard shortcut to deselect text inside Claude Code?**

*After selecting text in Claude Code's interface, I'd love one key that drops the selection. Possible?*

It is, through a keybinding action named `selection:clear`. Claude Code 2.1.234 (August 17, 2026) added this action so that you can bind a key of your choice to clearing an in-app text selection. It works in the agents view as well as elsewhere in the app. Bind `selection:clear` to whichever key you prefer, and pressing that key removes the current selection. You need version 2.1.234 or later, which `claude --version` will confirm.